Last spring, an online furniture retailer tested every thinking level for its product-listing writer on Claude Fable 5.1 and settled on one. Now the team is switching to Claude Fable 5.2, and the pull request changes the model while leaving the old level in the config file.

That level deserves a fresh test. Effort, the setting that governs how much the model thinks and how many tokens it uses, ranks the same way across Claude models: `medium` sits above `low` and below `high` everywhere. The amount of thinking at a given level, however, can differ between models.

Anyone moving to Claude Fable 5.2 from Claude Fable 5.1 or Claude Opus 5.5 should rerun the effort sweep, running the same evals at each level. For the retailer, the sweep begins at `high`, the default for Claude Fable 5.2 on the Claude API.